**Timeline of a `/new-sdk-app` Session**

This timeline follows the order of events that the `/new-sdk-app` command lays out for Claude. The command belongs to the Agent SDK Development Plugin (`agent-sdk-dev`) in the `anthropics/claude-plugins-official` repository, and it sets up a new Claude Agent SDK application.

**Opening.** Claude is instructed to begin with only the first requirement question and to wait for the user's answer before moving to the next. Asking several questions in a single response is ruled out.

**Before installation.** No package is to be installed until Claude has looked up its latest version, either with WebSearch or by checking npm or PyPI directly. Claude is also told to consult the official documentation for version-specific requirements, such as the Node.js version or the Python version.

**After installation.** Claude verifies which version was actually installed and tells the user.

**Once files and dependencies are in place.** A verifier agent examines the project: `agent-sdk-verifier-ts` for TypeScript or `agent-sdk-verifier-py` for Python. The command describes its scope as SDK usage, configuration, functionality and adherence to official documentation. Claude then reads the verification report and deals with any issues it raises.

**After setup is complete and verified.** Claude shows the user four common next steps: how to customize the system prompt, how to add custom tools via MCP, how to configure permissions and how to create subagents.